# Annotated listing: the editing steps of a Word document Skill

An Agent Skill gives Claude task instructions through a `SKILL.md` file. The listing below comes from an example Skill that edits Word documents through their XML, and the notes explain what each step does.

```markdown
## Document editing process

1. Make your edits to `word/document.xml`
2. **Validate immediately**: `python ooxml/scripts/validate.py unpacked_dir/`
3. If validation fails:
   - Review the error message carefully
   - Fix the issues in the XML
   - Run validation again
4. **Only proceed when validation passes**
5. Rebuild: `python ooxml/scripts/pack.py unpacked_dir/ output.docx`
6. Test the output document
```

**Steps 2 and 3.** These form a feedback loop: a validator runs, Claude repairs what it reports, and the validator runs again until nothing remains. Writing this cycle into a Skill greatly improves output quality. Because `validate.py` follows the edit directly, errors are caught early.

**Step 4.** The bold line is a gate. It keeps `pack.py` from running while validation is still failing.

**Steps 5 and 6.** Rebuilding `output.docx` is not the last action. Claude also tests the document that results.

**Where such steps fit.** A Skill that handles more than edits can open with a decision about the kind of request, which is the conditional workflow pattern. Existing documents take the editing branch: unpack, modify the XML directly, validate after each change, and repack when complete. New content takes a creation branch, where Claude builds the document from scratch with the docx-js library and exports it to .docx. If the branches become large or complicated with many steps, consider moving them into separate files and telling Claude to read the one that matches the current task.